**Q: Our tunnel's page in claude.ai says "Use connect tokens for this tunnel," and the Helm chart is a `3.0.0-alpha` release. Should I go ahead and create a token now, then sort out the upgrade later?**

Hold off on both. For an MCP tunnel in Claude Enterprise that runs a `3.0.0-alpha` release, contact your Anthropic account team first and get the steps from them. That conversation comes before creating a token as well as before upgrading. Alpha releases use different values and different image names, which is why the account team supplies the procedure. When you schedule the work, allow for the fact that the upgrade can cut long calls. The tunnel keeps its ID, domain and connectors.